**I saw "fleet management" come up in a discussion of Spotify's engineering. What does the term mean there?**

Fleet management is Spotify's name for infrastructure it built to apply mutations, meaning code changes, across its entire code base, which lives in thousands of repositories. Niklas Gustavsson, Spotify's Chief Architect and VP of Engineering, described it in an Office Hours interview with Boris Cherny. Before fleet management, Spotify handled a migration by sending a description or tutorial to all its teams and asking each to migrate its components manually. Gustavsson said that meant hundreds of teams doing the same operation over thousands of components, and each migration took months. Fleet management was designed to replace that process.